**Reading a tool request from Claude on Amazon Bedrock**

An application that gives Claude tools through the Amazon Bedrock Converse API receives two kinds of reply. An ordinary reply is text. A reply in which Claude wants to use a tool is an assistant message whose content is a list of several parts.

The first is a Text part, a sentence meant for a human reader. When a user asks for the time, it might read: "I can help you find out the current time. Let me find that information for you". The second is a `toolUse` part, which is structured data meant for your code. It states which tool to run and which arguments to supply.

Three fields make up the `toolUse` part:

| Field | Meaning | Example |
|---|---|---|
| `toolUseId` | A unique identifier for this request | Supplied in the response |
| `name` | The exact tool name from your JSON schema | `get_current_datetime` |
| `input` | A dictionary of arguments for your function | `date_format` set to `%H:%M:%S` |

The `name` and `input` fields are used immediately, because together they describe the function call. The `toolUseId` is used one step later. Your application needs it when it sends the tool's result back to Claude, so it must be retained while the function runs.

To tell the two kinds of reply apart, read `stopReason`, a field at the top level of the Converse response. The value `"tool_use"` means that Claude wants a tool called instead of simply answering in text. That value is the cue to pull out the tool information and execute the requested function.